# How to update Claude Code skills, agents and hooks for 2.1.218 and 2.1.219

Authors who extend Claude Code with skills, agent markdown files and hooks (handlers that fire on an event) can work through these steps.

**1. Decide whether each forked skill should run in the background.** Claude Code 2.1.218 changed skills with `context: fork` so that background execution is the default. To opt one skill out, add `background: false` to it:

```yaml
context: fork
background: false
```

**2. Use any accepted boolean spelling.** Frontmatter is the metadata block at the top of a file. For skill and plugin frontmatter booleans, 2.1.218 added `yes`, `no`, `on`, `off`, `1` and `0` as accepted values, matched case-insensitively. The values `true` and `false` remain valid.

**3. Remove colons from agent names.** Since the change in 2.1.218, agent markdown files reject a name containing `:`, because that character is reserved for plugin namespacing. Rename any agent whose name includes it.

**4. React to new working directories.** Version 2.1.219 added the `DirectoryAdded` hook. It fires after a new working directory is registered in the middle of a session, either by `/add-dir` or by the SDK's `register_repo_root` control request.

**5. Check which model the claude-api skill targets.** In 2.1.219 this skill was updated to default to Claude Opus 5 and to offer a migration path from Opus 4.8. That release added Claude Opus 5 under the ID `claude-opus-5` and made it the default Opus model at the time.